A platform engineer at a logistics firm plans to repoint the company's Claude for M365 add-in at a new gateway address. Staff use a third-party platform deployment and do not sign in with Claude accounts. He wants to know what they will see afterwards.

In this kind of deployment, chat history has to match the connection as well as the user, organization, and Office app. The connection means the gateway URL, Foundry resource, Google Cloud project, or AWS account. After the change, earlier conversations disappear from the list until the earlier connection is used again. They still count toward the 50 conversations that each app keeps, so the oldest get deleted as people save new ones. He should also warn Outlook users: signing out in order to change the connection deletes Outlook conversations.